**One conversation, two kinds of requests**

Homeowners chat with a renovation planner built on the Claude API. Some turns ask for a paint color's name, and others ask for a resequenced contractor schedule. Testing at two thinking depths gave a mixed result: the cheap setting handled routine turns and failed the scheduling ones. The developer tried flipping the request-wide setting mid-chat and lost cache hits.

That loss is expected, because changing top-level effort (`output_config.effort`) mid-session invalidates the prompt cache. The fitting tool is per-message effort, which keeps the cached prefix where it is accepted. Run routine user turns at the lower level and raise effort only for turns that need it.

Before building on it, check Anthropic's Per-message Effort page for where it is accepted, when a change takes effect and how long it holds. Something must still identify the hard turns, and the result needs validating on the eval.